**Decision guide: which Azure consent does a Claude Office add-in deployment need?**

Admin consent is a tenant-wide approval in Azure. The claude-for-msft-365-install plugin from anthropics/financial-services describes two separate consents for the Claude Office add-in, and three questions settle which ones apply.

**Does the manifest set `entra_sso=1`?** The manifest is the XML file that configures the add-in. If it has this setting, admin consent for Entra SSO is needed; otherwise it is not. Gateway and Vertex setups that use org-wide config can skip this consent, since they don't use Entra. If the manifest sets `graph_client_id`, pointing to the organization's own Entra app, consent is managed directly on that app.

**Is the Outlook manifest being deployed?** If so, Claude for Outlook needs Microsoft Graph consent. Turning `entra_sso` off does not remove the requirement, because the two consents are independent. A deployment without the Outlook manifest does not need Graph consent. Skipping it in an Outlook deployment means that each user meets a "Need admin approval" wall the first time Claude tries to read mail.

**Does the organization's policy forbid consenting to a third-party app?** In that case Claude for Outlook can still be deployed, in three steps:

1. Register a single-tenant Entra app with the same delegated Graph permissions: Mail.ReadWrite, Calendars.Read, People.Read, User.Read and offline_access.
2. Grant admin consent on that app.
3. Pass its client ID as `graph_client_id` when generating the Outlook manifest.

The data flow stays the same. Approval lives under the organization's app instead of Anthropic's.